**Exact format or best judgment: wording the lead-in**

An API response or a data format has strict requirements, whereas an analysis report may benefit from being adapted to its findings. Someone writing an Agent Skill on Claude Platform signals the difference in the words placed above the output format. "ALWAYS use this exact template structure" suits the strict case. "Here is a sensible default format, but use your best judgment based on the analysis" gives Claude room in the flexible case. Both are forms of the template pattern, whose strictness follows the use case.